**We've picked a handful of Claude plugins we'd like the whole company to work from. What's the best way to hand them out, and would our developers get them too?**

Set up a plugin marketplace. Owners on Team and Enterprise plans can create these marketplaces to distribute a curated set of plugins across the organization. Doing so gives you control over which plugins users see and use in chat, in Claude Cowork, and in Claude Code. For your developers there's one condition: the Claude Code part applies to users who sign in to Claude Code with their Claude account. The Help Center article "Manage plugins for your organization" has more detail.